An aquarium-supply retailer still runs its tank-setup advisor on Claude Sonnet 4.6 through the Claude API. The team assumes that app-triggered conversation summaries need a newer model and has budgeted time for a migration.

No migration is needed for this. On-demand compaction, in which the app sends the `compaction` parameter and gets a summary block back, is in beta on select models through the Messages API, and Claude Sonnet 4.6 is one of them. The Claude API list is:

- Claude Haiku 5.5
- Claude Sonnet 4.6, 5, 5.5 and 5.6
- Claude Opus 4.6, 4.7, 4.8, 5, 5.5 and 5.6
- Claude Fable 5, 5.1 and 5.2
- Claude Mythos 5, 5.1, 5.2 and Claude Mythos Preview

Send the `compact-2026-09-04` beta header on the summary request and on every request carrying the block. Other platforms have their own model lists.